Getting a nonprofit from "provisioned" to "configured and in use" is the goal Anthropic sets for one of its Claude webinars. The method includes checking the setup through testing and verification ahead of inviting colleagues, guided by a checklist in which each step is paired with its admin console path. That webinar is "Claude IT Setup for Nonprofits".